# Worked example: a first summary of a sublease with claude-sonnet-5-5

This example from the Claude Cookbook uses the `anthropic` Python SDK to summarize a publicly available sublease agreement from sec.gov.

**Input.** A helper, `get_llm_text(path)`, produces the document string. It runs `extract_text_from_pdf` (which reads pages with `pypdf`), passes the result to `clean_text` for cleanup, and finishes with `prepare_for_llm`, which truncates it. That string becomes `text` below.

**Request.**

```python
def basic_summarize(text, max_tokens=8192):
    prompt = f"""Summarize the following text in bullet points. Focus on the main ideas and key details:
{text}
Wrap your entire summary in <summary></summary> tags.
"""
    response = client.messages.create(
        model="claude-sonnet-5-5",
        max_tokens=max_tokens,
        system="You are a legal analyst known for highly accurate and detailed summaries of legal documents.",
        messages=[{"role": "user", "content": prompt}],
        stop_sequences=["</summary>"],
    )
    return get_text(response).split("<summary>", 1)[-1].strip()

text = get_llm_text("data/Sample Sublease Agreement.pdf")
print(basic_summarize(text, max_tokens=8192))
```

Here `client` is an `anthropic.Anthropic` instance and `get_text` joins the text blocks of the response. The work is divided between two places. The `system` parameter assigns a role, that of a legal analyst with a reputation for accuracy and detail, while the user message carries the instruction, the document and the tag request.

**Output.** The sample run returned bullets under the headings Key Points, Major Terms, Key Obligations and Notable Provisions. It named Cohen Brothers, LLC as sublessor and Taberna Capital Management, LLC as sublessee, and reported 2,000 square feet of office space for 5 years starting April 1, 2006.

**Assessment.** The result is a simple summary. A bare request for bullet points may miss nuances that legal or financial documents require, so this function serves as a baseline to improve on.